Plugin marketplaces for Claude Code can be hosted on a GitHub Enterprise Server (GHES) instance, and this arrangement is supported on Team and Enterprise plans. One caveat applies: the credential requirements are not uniform. They differ by surface, so what one surface needs in order to use a GHES-hosted marketplace may not match what another needs.